**Approving a call, then running it, in Managed Agents**

Approval of a custom tool call in a Claude Managed Agents session with async tools takes two steps. First the client sends its decision, allow or deny, as a `user.tool_confirmation` event; it does this on arrival of the call rather than at an idle. Then, for an allowed custom tool, it waits to see the server's echo of that confirmation and only at that point starts the tool. The first step applies to any tool-use event whose `evaluated_permission` is `ask`.